**Two model changes in Anthropic's TypeScript package for Google Vertex**

One model was flagged as deprecated and another was added in two 2026 releases of the Anthropic TypeScript Vertex SDK. The deprecation mark came first, on 2026-06-05 in version 0.17.0, and it applied to Claude Opus 4.1. The addition followed on 2026-09-28 in version 0.20.0, whose only feature was the model `claude-sonnet-5-5`.